Now and then Claude Sonnet 5.5 declines a request in a history-quiz generator, and the developer has wrapped each call in hand-written logic that detects the refusal and tries again elsewhere. The app runs on Claude Models on Google Cloud (Anthropic managed).

Server-side `fallbacks` is the platform feature for this, in beta here, including the `"default"` form on Claude Sonnet 5.5:

```json
"fallbacks": "default"
```

The `"default"` form goes with beta `server-side-fallback-2026-07-01`; the array form takes either that or `server-side-fallback-2026-06-01`. Google's Vertex AI doesn't support server-side `fallbacks`, but that says nothing about the Anthropic-managed platform.

The developer should be ready for a rejection: if the API rejects the `fallbacks` field here, the remedy is to drop the field and use the SDK's `BetaRefusalFallbackMiddleware` instead.